The communications officer of a museum has reviewed what Claude found about the institution's voice. She wants to keep the findings for next week's team meeting, and she also suspects the search did not turn up enough material.

Both needs are covered by options in the discover-brand skill of Brand Voice, Tribe AI's plugin for Claude Cowork. The skill searches connected platforms for brand materials and presents a discovery report, after which Claude is told to offer next steps.

"Save report" stores the discovery report in one of two places: Notion, or a local file. That gives the officer something to bring to her meeting.

"Expand search" is meant for cases where coverage is low. It works in either of two ways, by searching additional platforms or by searching deeper. These two options sit alongside generating guidelines now and resolving open questions first.